# Migration guide: from swapping the `tools` array to tool search on the Claude API

Many agents begin with a router that picks a handful of tools per turn and rebuilds `tools` for each request. This guide explains why that pattern conflicts with prompt caching and what replaces it.

## What the router costs

The Claude API caches a prefix in the order `tools`, `system`, `messages`, and a change invalidates its own level plus everything after. Tool definitions are at the front, so each modification discards all three caches.

Models with preserved thinking add a correctness problem. An edit to the tools, the system prompt or an earlier message invalidates the thinking blocks after the edit. Modifying a definition or adding the web search tool qualifies, and a request that sends those blocks back can receive a 400 error. On these models, tools and instructions should be changed by appending a message.

## The replacement

1. Choose a small group of tools that every conversation needs. Keep them always loaded and cached with `cache_control`.
2. Mark the remaining tools with `defer_loading`, which keeps them out of the system-prompt prefix.
3. Let the model find deferred tools through tool search.

A discovered tool's definition is appended inline to the conversation history as a `tool_reference` block. The prefix is never touched, so the same cache hit continues on every turn while the usable tool set grows.

## If tools use strict mode

Strict mode relies on a grammar constructed from the tool list, and that grammar is cached too. On Claude 5.5 and earlier models, deferral has no influence on grammar construction: the grammar comes from the complete list, including deferred tools. Loading tools on demand therefore preserves grammar caching on those models along with prompt caching.